What must a module's documentation contain? In Anthropic's standard Claude Code plugin example, the answer is four things: the module's purpose, an overview of its public API, usage examples and dependencies. Functions have their own list, covering purpose, typed parameters and a typed return value, with example usage required only for public functions. Both lists are in the `code-standards` skill of the made-up `code-quality` plugin, shown in plugin-dev's plugin-structure skill in anthropics/claude-plugins-official.